`getNextPage()` fetches the following page of a paginated Claude API list in the Anthropic TypeScript SDK, and its companion `hasNextPage()` reports whether such a page exists. Both are convenience methods on the page object that an awaited list method returns. A `while` loop combines them: test with `hasNextPage()`, then await `getNextPage()` and assign the result back to the same variable.

```typescript
let page = await client.messages.batches.list({ limit: 20 });
while (page.hasNextPage()) {
  page = await page.getNextPage();
  console.log(page.data);
}
```